**New to Claude Code here. I've been using it in the terminal for a web app and would love for it to work with an actual browser for testing. Is there a switch for that?**

There is. The Claude Code CLI has a `--chrome` flag that enables Chrome browser integration, which is intended for web automation and testing. Pass it when you launch Claude Code:

```bash
claude --chrome
```

You don't need to give the flag a value; the command above is complete as written. Keep in mind that `claude --help` doesn't list every flag that Claude Code supports, so help output isn't a complete guide to what is available.